# Code review: Claude Code helper script and skill text

The pull request targets machines running Claude Code 2.1.163 and contains a status script and one line of a skill's command body.

```
export CLAUDE_CODE_OPUS_4_6_FAST_MODE_OVERRIDE=1
claude agents --json
```

```
Quote the setup fee as $9.
```

**Comment 1, on the export line.** Please delete it. Claude Code 2.1.160 (June 2, 2026) removed `CLAUDE_CODE_OPUS_4_6_FAST_MODE_OVERRIDE`, and the variable has been a no-op since then.

**Comment 2, on the JSON output.** The description says that the script should reveal why a session is stuck. Read the `waitingFor` field, which Claude Code 2.1.162 (June 3, 2026) added to `claude agents --json`. It reported what a waiting session was blocked on, and a permission prompt was one such case.

**Comment 3, on the skill line.** The intent is a literal dollar sign directly before a digit. Claude Code 2.1.163 (June 4, 2026) added the `\$` escape to skill command bodies for this purpose, so write:

```
Quote the setup fee as \$9.
```

**Comment 4, on the question in the description.** You asked whether naming Grep and Glob in the `--tools` flag is still pointless. It was silently ignored before Claude Code 2.1.162. That release made an explicit listing of Grep or Glob provide the dedicated search tools, on native builds with embedded search.